**Nobody at our company uses Office Agent. Should my parser for Claude Enterprise Analytics API user activity expect that block to be null or missing?**

Neither. Per-product metric objects, such as the Office Agent or Cowork metrics on a user-activity record, are on every record. When an organization has no usage of a product, the object is still there and holds zero counts instead of being `null`. One product behaves differently: Chat and Cowork unified, which brings Cowork's features into claude.ai chat. On deployments that don't offer it, its fields are omitted from the response altogether. Treat `chat_cowork_unified_metrics` as optional in your parser, and expect the other per-product objects to be present.